Typically 2-4 cycles of drafting and review are what Anthropic's "Building Effective AI Agents" guide estimates for an illustrative system that documents an API from its codebase. In each round, a technical evaluator agent compares the text with the real implementation for correct examples, parameter types and endpoint coverage, and a generator agent revises it until every criterion is satisfied. The initial draft describes endpoints, parameters, examples and authentication requirements. This hypothetical API documentation creator is the guide's illustration of an evaluator-optimizer workflow.